**Q: Debugging here. I only want a dump of event types and IDs for a Claude Managed Agents session. Must I set up SSE in PHP for that?**

No server-sent events (SSE) stream is required. Poll the session's events with `list()` and loop over the result:

```php
foreach ($client->beta->sessions->events->list($session->id)->pagingEachItem() as $event) {
    echo "{$event->type}: {$event->id}\n";
}
```

Each line shows an event type, such as `agent.message` or `agent.tool_use`, followed by that event's ID. The call lives in the beta namespace of the PHP SDK and works with the default HTTP client, since the streaming Guzzle transporter is needed only for `streamStream()`. It returns past events, so run it again when you want to see what has happened since.